**Q: I found SEP-994 marked "Final." I assume that means it's kept up to date and I can treat it as the current word on MCP?**

No. For SEP-994, the Model Context Protocol (MCP) proposal on shared communication practices created on 2025-07-17, Final status means the text is preserved as a historical record of the design as it was accepted. Changes made to the protocol after finalization don't get folded back into it.

So read SEP-994 to learn what was agreed at the time and why. When you need authoritative requirements for MCP, go to the current MCP specification and its changelog instead.